Wholesale orders at a bakery go through Claude, with strict mode switched on for the ordering tools. The developer wants to hold back seasonal tools, such as holiday hamper orders, until a customer needs them. A colleague objects that changing which tools are visible might throw away the cached work behind strict mode.

On Claude 5.5 and earlier models, that doesn't happen. `defer_loading` acts independently of grammar construction for strict mode in the Claude API. The grammar is built from the full list of tools, whichever of them are deferred, so grammar caching is preserved when tools load dynamically.

The bakery can mark the seasonal tools with `defer_loading` and let Claude find them through tool search. Prompt caching holds up as well: deferred tools stay out of the system-prompt prefix, and a discovered tool is appended to the conversation history as a `tool_reference` block.